`nano-banana-2`, according to the QuickDesign skill's avatar reference in anthropics/claude-plugins-community, tends to "improve" an image when it regenerates it. It bumps perceived sharpness, adds professional studio lighting, smooths skin and removes the tells of a phone selfie. For user-generated-content (UGC) ads, the reference says, these changes kill the authenticity that makes the ad work.